After a workload exchanges its identity provider's JWT through Workload Identity Federation on Claude Platform, it authenticates with a short-lived token that begins with `sk-ant-oat01-`, sent as below.

```http
Authorization: Bearer sk-ant-oat01-...
```

That string arrives in the `access_token` field of the OAuth 2.0 response from `POST /v1/oauth/token`. The token's lifetime, counted in whole seconds, appears in `expires_in`. What the matched federation rule granted is reported as an OAuth scope in `scope`, and the fixed value `Bearer` fills `token_type`.